Habit made a TypeScript developer define every browser action of her job-application filler as `name = async (...) => {...}`. She also named the keyboard action `type`. The agent, on `claude-sonnet-5`, can't use any of them.

The browser toolset in the TypeScript SDK (beta) has two rules for a driver, the subclass of `BetaAbstractBrowserToolset20260801` that operates the browser. First, the SDK looks for members on the class prototype, so they have to be methods; arrow-function fields aren't found there. Second, the `type` member is spelled `type_`.

```typescript
class ApplicantBrowser extends BetaAbstractBrowserToolset20260801 {
  // Not found by the SDK:
  // type_ = async (ctx, input) => { ... };

  async type_(ctx, input) {
    // enter the text in the page
  }
}
```

Each method takes the call context and the member's typed input, with input types coming from `@anthropic-ai/sdk/resources/beta`.